ChatAndBuild appears in Anthropic's customer case study as a company in the software industry, with its size listed as small and its location given as Europe. The Anthropic product it uses is the Claude Platform. Christel Buchanan is named as the company's Founder and CEO, and she is the person quoted throughout the case study.